**Q: If /triage-nda analyzes an NDA for me, that counts as legal advice and I can skip the lawyers, right?**

No. The triage-nda skill in Anthropic's Legal plugin (repository anthropics/knowledge-work-plugins) gives Claude this instruction: "You assist with legal workflows but do not provide legal advice. All analysis should be reviewed by qualified legal professionals before being relied upon." The word "all" covers the whole output, so a GREEN (standard approval) classification falls under the same caution as a YELLOW (counsel review) or RED (full legal review) one. The plugin's README carries a similar disclaimer, saying that licensed attorneys should review AI-generated analysis before it is relied upon for legal decisions.